A clinic scheduler is answering Claude's questions during plugin customization and worries that a question about her chat tool might not list the one she uses, or that some category might not apply to her at all. The cowork-plugin-customizer skill in Anthropic's knowledge-work-plugins repository addresses both cases in its reference file search-strategies.md. When no knowledge MCPs (the connections used for automatic discovery) are configured, the file tells Claude to use AskUserQuestion, which puts questions to the user.

According to the file, AskUserQuestion always includes a Skip button and a free-text input box for custom answers. For that reason it tells Claude not to include `None` or `Other` as options. The scheduler can type the name of an unlisted tool into the free-text box, and she can press Skip when a category has no answer at her clinic.